The pre-flight scan is a check that the `CLAUDE.md` of anthropics/claude-code-playground tells Claude to run before committing. That file, which holds the working instructions for Anthropic's GitHub playground of Claude Code setups, skills and demos, describes it as "the private repository's pre-flight scan". Running the scan is only half of the instruction, because Claude is also told to fix anything that the scan reports.